A registered 501(c)(3) organization, an organization that is the international equivalent of one, a public K-12 school and a private K-12 school have something in common: each is eligible for Anthropic's nonprofit rates on Claude. Those rates are offered through Claude for Nonprofits, the Anthropic offering that pairs nonprofit pricing with skills, plugins and free training.